# How to require assignment on the M365 MCP Server for Claude app

The remote Microsoft 365 connector, which Anthropic hosts for Claude Desktop on 3P, appears in Microsoft Entra as an enterprise application named **M365 MCP Server for Claude**. Requiring assignment on that app has two effects. Entra accepts only an administrator's consent for the app's permissions, and this holds even in a tenant whose user consent settings would normally let people consent for themselves. In addition, only assigned users can get a token for the app.

The second effect sets the order of work: assign people first, and turn the setting on afterward.

1. Sign in to the Microsoft Entra admin center at https://entra.microsoft.com, go to **Enterprise applications**, and open **M365 MCP Server for Claude**.
2. Under **Users and groups**, add every user or group that uses the connector, whether in Claude Desktop or in claude.ai. Include people who only read mail, files, or chats through the connector, because they need a token too.
3. Open **Properties** and set **Assignment required?** to **Yes**.
4. If anyone in the tenant also uses the Microsoft 365 connector in claude.ai, make the same change on a second app, **M365 MCP Client for Claude**. Anthropic's support article "Set up the Microsoft 365 connector" describes that change.

Use this procedure after revoking the connector's write scopes, such as `Mail.Send` or `Files.ReadWrite.All`, in a tenant that allows user consent. It leaves administrators as the only people who can approve the app's permissions.

These controls apply to the connector service at `microsoft365.mcp.claude.com`. For write actions on a FedRAMP or GovCloud deployment, contact your Anthropic representative.